**Help desk questions: Claude Code and Claude Desktop under the Enterprise Admin Console**

*Our connection is Vertex AI with Interactive sign-in. Must we register a new OAuth client for Claude Code?*
No. This is in-app Google sign-in, and Claude Code uses the OAuth client that was created for Claude Desktop. The developer needs Claude Code 2.1.340 or later and a Google account that can access the project. The terminal must reach `oauth2.googleapis.com`, and the browser must reach `accounts.google.com`. Older versions require the developer's own Google Cloud credentials.

*We registered the terminal's redirect URI for in-app Workforce Identity sign-in. How can we tell that it works?*
Wait until sign-in from Claude Code is on. Then pick one developer who has Claude Code 2.1.345 or later, and have them run `/login` and authenticate at the identity provider. In `/status`, `signed in` on the **Google Cloud sign-in** row confirms the registration.

*Why can't the terminal use our gateway?*
Two preparation steps apply to a gateway, and to an Amazon Bedrock proxy that uses **Identity provider sign-in (OIDC)**. If developers sign in through your identity provider, the redirect URI for the terminal has to be registered. If the sign-in flow is `broker`, browser sign-in has to be allowed first, and its last step, **Turn on both switches**, is taken only when you turn on sign-in from Claude Code.

*Why does one user not see our announcement?*
`companyAnnouncements`, set in the JSON on the console's **Claude Code** page, shows in the Code tab of Claude Desktop 20.24353.0 or later. SSH sessions are excluded.

*Where did Claude's iOS Simulator tools go?*
Look for `disableMobileSimulatorTools` in the same JSON. When it's `true`, Claude Desktop 20.24353.0 or later doesn't give Claude those tools.